**Zoom Chatbot API: endpoint, grant type, scope?**

Send bot messages with `POST https://api.zoom.us/v2/im/chat/messages`. Authentication uses the Client Credentials grant, and the scope is `imchat:bot`, which is added automatically. Messages are formatted as rich cards with components, and they appear in Zoom Team Chat as coming from your bot. These details come from the API Selection Guide in the team-chat skill of the Zoom Plugin, in Anthropic's knowledge-work-plugins repository. Take care not to confuse this endpoint with `POST https://api.zoom.us/v2/chat/users/me/messages`, which belongs to the user-level Zoom Team Chat API and uses User OAuth.